Suppose a Java developer needs a value that the Claude API returned but that falls outside the documented response shape. The Anthropic Java SDK is typed around the documented API, so its convenient typed access targets documented fields, but it also offers a way to reach the rest. Undocumented response properties are accessed by calling `_additionalProperties()`.